What a reader sees attached to a cited sentence is decided by the developer, not invented by the model. When a supported Claude model such as claude-opus-5-6 cites retrieved content through the Claude API, the citation repeats the origin string and the descriptive heading that the application sent with that content. The origin can be a web address like `https://docs.company.com/product-guide` or an internal ID like `kb://article-1234`, provided it stays stable. These two values are the `source` and `title` fields of a `search_result` block.